**When exactly does `span.outcome_evaluation_end` fire, and what can I parse from it?**

I believed it only came after the grader produced a verdict, but I'd like that confirmed before writing the parser.

**Answer:** There are two triggers in Claude Managed Agents (beta). One is the grader finishing its evaluation of a single iteration against your rubric. The other is the session being interrupted while an outcome is active.

The verdict is in `result`, the grader's text is in `explanation`, and token counts are in `usage`. These fields of the event look like this:

```json
{
  "result": "satisfied",
  "explanation": "All 12 criteria met: revenue projections use 5 years of historical data, WACC assumptions are stated, sensitivity table is included...",
  "usage": {
    "input_tokens": 2400,
    "output_tokens": 350,
    "cache_creation_input_tokens": 0,
    "cache_read_input_tokens": 1800
  }
}
```